`EnvironmentCreateParams::new("my-dev-env")` starts a create request for a Claude Managed Agents (beta) environment in the Rust `anthropic` crate, with the environment's name as its argument. Its `.config(...)` accepts a `BetaCloudConfigParams`, whose `.networking(...)` receives a `BetaLimitedNetworkParams` for limited networking. Hosts that the agent needs are listed in `.allowed_hosts([...])` on `network`.

```rust
let network = BetaLimitedNetworkParams::new(); // add .allowed_hosts([...]) for needed hosts
let params = EnvironmentCreateParams::new("my-dev-env")
    .config(BetaCloudConfigParams::new().networking(network));
let environment_id = client.beta().environments().create(params).await?.id;
```